**Decision guide: matching Asana AI features to an existing team process**

Eric Pelz, Head of Technology for AI at Asana, gave this advice in Anthropic's customer story on the company: "The most effective way to adopt AI across your team is in the context of your existing work and processes." In his view, a team does not need to redefine its work from first principles. It can build on how it already collaborates and use AI to remove bottlenecks, add helpful insights, or even preemptively escalate to get support.

Asana found that the biggest challenge for teams was coordination, meaning questions like who is doing what by when, and why. Its platform ties top-level goals to strategic portfolios, and those to cross-functional projects and individual tasks. The Asana AI features below all use Claude, and each answers a different need within that work.

- **If busy work is taking up the team's time,** Smart workflows built with AI Studio lets the team build workflows with AI agents and hand that work off.
- **If goals need better drafting or a common standard,** Smart goals helps write more effective ones and standardize them across the entire organization.
- **If work needs to be actioned faster,** Smart chat surfaces insights and recommendations across work and tools.
- **If keeping up with tasks, projects or portfolios is the difficulty,** Smart summaries helps with that and offers proactive insights on the most important initiatives.